**If `ServiceTier::AUTO` is just `:auto` when my Ruby code runs, what do I gain by typing the whole constant for a Claude request?**

You gain type information. In the Anthropic Ruby SDK, the `service_tier` parameter of `anthropic.messages.create` accepts `Anthropic::MessageCreateParams::ServiceTier::AUTO` or the literal `:auto`, and the constant is indeed `:auto` at runtime. Using the constant preserves the tagged type that Sorbet sees:

```ruby
# Revealed type: T.all(Anthropic::MessageCreateParams::ServiceTier, Symbol)
T.reveal_type(Anthropic::MessageCreateParams::ServiceTier::AUTO)

anthropic = Anthropic::Client.new
anthropic.messages.create(
  max_tokens: 1024,
  messages: [{role: "user", content: "Hello, Claude"}],
  model: Anthropic::Model::CLAUDE_OPUS_5_6,
  service_tier: Anthropic::MessageCreateParams::ServiceTier::AUTO
)
```

Swapping the last argument for `service_tier: :auto` is also permitted, so choose the constant when you want the tag kept.